To see the custom fields of one contact in Zoom Contact Center, a client calls GET `/contact_center/address_books/contacts/{contactId}/custom_fields` (`ListContactCustomFields`). Address book custom fields themselves are listed, created, fetched, updated and deleted under `/contact_center/address_books/custom_fields`, and the same five actions exist for address book units under `/contact_center/address_books/units`. All of these operations belong to the Address Books tag of the Zoom Contact Center API, as listed in the Zoom plugin's `contact-center.md`.